Dana handles purchasing for a furniture retailer. Her habit is to collect suggested contract changes in a separate note and then retype each one into the vendor's document, coloring the text by hand so that the other side can see what moved.

Claude can produce that marked-up file, known as a redline, if the prompt spells out the format. Dana attaches the contract and writes:

```text
Create a new file that is an exact copy of the contract with track changes enabled. The redlines should show deletions (strikethrough red text) and insertions (underlined colored text). Use a script to create real comments or suggestions in the margins of the doc for each edit explaining the issue. Flag anything that could bite us later.
```

The request covers a new exact copy, visible deletions and insertions, and real margin comments, added by script, that explain the issue behind every edit.